**Quick rundown of Claude Opus 4.8's limits and features, please? Deciding whether it fits a project with screenshots and very long inputs.**

Its Models API record (ID `claude-opus-4-8`) shows:

- Context window (`max_input_tokens`): 1,000,000 tokens
- Maximum output (`max_tokens`): 128,000 tokens
- Image input, meaning vision: supported
- Structured outputs: supported
- Thinking: the `adaptive` type is supported, and the `enabled` type is not
- Effort: supported, with levels including `low` and `max`

Screenshots are covered by image input, and long inputs have the 1,000,000-token window to work with. Watch the thinking entry if your design assumed the `enabled` type, since Claude Opus 4.8 reports it as unsupported. To confirm the live values, call `client.models.retrieve("claude-opus-4-8")` in the Python or TypeScript SDK.